A game studio is wrapping up a project. Its operations lead, Amara, plans to stop restricting which accounts can sign in to Claude Desktop and to offboard a dozen contract artists in the same afternoon. The artists use their own laptops and want their personal accounts to work there again.

To lift the block on every device, Amara turns off the **Block other accounts after a member signs in** switch in the Enterprise Admin Console, under **Desktop sign-in** in **Organization settings > Desktop 3P > Connection**.

The offboarding has to wait. A device learns about the change only when a user next uses Claude Desktop there while signed in to the studio's organization. A removed user's device can't get the change. Amara should turn off the switch first, let the artists' devices pick it up, and remove those users from the organization only afterward.